An online bookstore's developer keeps trying to remove a retired merchandising Slack channel through Terraform. Every attempt ends in a `400` with no error code. He has already turned Claude off in the channel, and the result is the same.

For Claude Tag (beta, Claude Enterprise organizations only), a codeless `400` on removal means the channel has a setting that stops the API from removing it. This differs from the `slack_channel_enabled` refusal, which `enabled = false` resolves. Here, turning Claude off doesn't help.

The fix has two parts:

1. Stop managing the `anthropic_beta_claude_tag_slack_channel` resource in Terraform. Use a `removed` block, or run `terraform state rm` before deleting the resource block. Deletion protection doesn't stand in the way of either.
2. Ask an organization owner to remove the channel in claude.ai.